SuperMe in Claude starts from a business question, according to the connector's Claude marketplace listing. A user asks the question, and the listing says this finds the people with the most experience on that problem. From there the user can get instant perspectives grounded in those people's work and compare the answers. Going deeper is possible in two ways, either with that group of people or with individual profiles.